**Upgrade notes for TypeScript projects that stream Claude tool input**

Eager input streaming makes the Claude API send a user-defined tool's input on a streamed request as it is generated, unbuffered and unvalidated. How a TypeScript tool-runner (beta) tool opts in depends on the installed package. From `@anthropic-ai/sdk` 0.136.0 on, `betaZodTool()` and `betaTool()` take `eager_input_streaming` as an option. Projects on an earlier release add it with a spread:

```ts
const tool = { ...betaZodTool({...}), eager_input_streaming: true }
```

`betaZodTool` suits this mode: it checks the parsed input with Zod and skips `run` when the check fails, as Python's `@beta_tool` does for functions with typed parameters.

Error handling deserves a second look during the upgrade. The SDK materializes tool input at the `content_block_stop` event, so JSON that it cannot parse at all rejects whichever promise is pending then. For code that iterates events, that is the `for await` loop; otherwise it is `await stream.finalMessage()`. A `try` around only the final read misses the first case, so enclose both:

```ts
try {
  for await (const event of stream) {
    render(event);                        // application code
  }
  message = await stream.finalMessage();
} catch (err) {
  if (!isToolJsonError(err)) throw err;   // application helper
  if (++attempts >= MAX_ATTEMPTS) throw err;
  // otherwise retry
}
```

The first line of the `catch` keeps the handler narrow. Typed API errors such as `RateLimitError` and `AuthenticationError` have to propagate, or a rate-limit or credentials problem gets retried as though it were bad JSON. The second line puts a ceiling on retries.